**Q: We roll out Claude Desktop as a third-party deployment, and staff find the "What's new" pop-ups distracting. Can I switch them off without taking away release notes?**

The key you want is `disableFeatureDiscovery`, added for third-party (3P) deployments in Claude Desktop v1.21459.0 (2026-07-14). It hides unprompted feature announcements, such as the "What's new" nudge that appears after an update and the new-feature tips. Release notes remain available from the menu, so anyone who wants to read about an update can still open them. The key targets announcements the app shows on its own initiative, which is exactly the split you're describing.